**Can we reuse our existing sandbox workers with a self-hosted Managed Agents server?**

*We already run self-hosted sandboxes against the hosted Claude Managed Agents service. Moving to our own server now. Do those workers get thrown away?*

You can keep them. If you already run self-hosted sandboxes with the hosted Claude Managed Agents service, the same workers can serve a self-hosted server. They do need reconfiguring: point them at your server.

Finish that step before you depend on the new setup. A self-hosted server starts sessions even when no worker is available, and such a session stalls with no error at the first call that needs a worker. Make sure that each environment on your server has a worker polling it.